**Q: I monitor a Claude Code self-hosted runner orchestrator. Can I separate queue waits for re-opened sessions from new ones, and see when sessions never get a runner?**

Yes. Claude Code 2.1.328 (November 19, 2026) added an orchestrator metric for each need.

For waits, look in the orchestrator's `/metrics` for this one, which lets a re-opened session's wait be told from a new one's:

```
claude_code_self_hosted_orchestrator_session_queue_wait_by_reason_seconds
```

For abandoned starts, use this one, which counts by cause how often Anthropic gave up starting a runner for a session:

```
claude_code_self_hosted_orchestrator_sessions_given_up_total
```

Both belong to the self-hosted runner's orchestrator and arrived in version 2.1.328.